**Quick check: is `BetaClaudeCodeManagedSettingsMode` a union of just two types?**

Yes. In the beta Claude API, `BetaClaudeCodeManagedSettingsMode` represents an organization's Claude Code managed settings mode, and it is one of two types:

```
BetaClaudeCodeManagedSettingsMode = BetaClaudeCodeManagedSettingsOrganizationMode or BetaClaudeCodeManagedSettingsRBACGroupsMode
```

The first variant, `BetaClaudeCodeManagedSettingsOrganizationMode`, is the organization mode. The second, `BetaClaudeCodeManagedSettingsRBACGroupsMode`, is the RBAC Groups mode. Code that handles a value of this type has those two cases to cover. A separate type with a similar name, `BetaClaudeCodeManagedSettingsModeParam`, is the parameter form of the mode and also has two variants. The organization's mode itself is retrieved with `GET /v1/organizations/claude_code/managed_settings/configuration`.